To find out which custom tool calls failed while the TypeScript SDK was running them for a Claude Managed Agents session, iterate over the calls and check `call.isError`, using `call.name` in the report. The object you iterate is the session tool runner itself, created by `client.beta.sessions.events.toolRunner`, since it is an async iterable. When the runner should stop, the method to call is `runner.abort()`.

```typescript
for await (const call of runner) {
  if (call.isError) console.error(`${call.name} failed`);
}
```